"There was an error logging you in" is an example of a generic login error that can appear when signing in to a Claude account. Three troubleshooting steps address it: make sure no VPN is in use when accessing Claude, disable any browser extensions that are currently active, and clear the browser's cache and cookies. If the error persists after those steps, check Claude's status page, status.claude.com, for active incidents.